# Where Does the Setting Live? A Map of Scopes on the Claude Platform

Finding the right control starts with knowing which object it belongs to. Four changes from June 2026 sit at four different levels.

**Organization: usage tier.** On June 26, 2026, Claude API usage tiers were consolidated into Start, Build and Scale. The tier belongs to the organization. Most organizations moved up, none received lower limits, and the result was visible in the Claude Console at platform.claude.com/settings/limits.

**Credential: `injection_location`.** In Claude Managed Agents, vaults hold credentials. From June 30, 2026, an environment variable credential accepted an `injection_location` setting. It determined where the value was substituted at egress, as the agent's request goes out: the headers, the body, or both.

**Session: `agent_with_overrides`.** Also from June 30, 2026, a Claude Managed Agents session could be created with an `agent` of this type:

```json
{"type": "agent_with_overrides"}
```

The fragment shows only the type. It allowed the model, system prompt, tools, MCP servers or skills to be replaced for that one session, leaving the agent unchanged.

**Tool: code execution version.** The version is chosen in the tool's own `type` field:

```json
{"type": "code_execution_20260120"}
```

No beta header was involved. The Python, TypeScript, Go, Java, Ruby, PHP and C# SDKs added support on June 18, 2026. This version added REPL state persistence and was the minimum for programmatic tool calling. It was available on Claude Fable 5, Claude Mythos 5, Claude Opus 4.5 and newer, and Claude Sonnet 4.5 and newer.